The writing-hookify-rules skill, at version 0.1.0, belongs to the hookify plugin in Anthropic's claude-plugins-official GitHub repository. Hookify creates custom hooks from small markdown rule files, and this skill covers how those files are written. According to its description, the skill should be used when a user asks to "create a hookify rule", "write a hook rule", "configure hookify" or "add a hookify rule". It also applies when someone needs guidance on hookify rule syntax and patterns.